`read:compliance_org_settings` is a retired scope of the Claude Compliance API. A scope is a permission attached to a key, and this one no longer authorizes any request. It cannot be selected or granted when a key is created. A Compliance Access Key (`sk-ant-api01-...`) whose only scope is the retired one receives a 403 with type `permission_error` each time it calls the organization settings endpoint:

```text
Missing required scopes. Got: ['read:compliance_org_settings'] Needed one of: ['read:compliance_org_data', 'read:org_audit']
```